**I'm new to Zoom apps and I only want to look at meetings, never change them. What can I actually fetch with the read permission?**

Quite a lot. Zoom's classic OAuth scopes `meeting:read` and `meeting:read:admin` are the permissions tied to the meeting read APIs, according to the classic scopes reference in the Zoom plugin for Claude (in `anthropics/knowledge-work-plugins`). Both cover Get a meeting, List meetings, List upcoming meetings and List meeting templates. They also cover Get meeting invitation, Get meeting's token, Get livestream details and Get a meeting survey. For registration there are List meeting registrants, Get a meeting registrant and List registration questions, and for polls there are List meeting polls and Get a meeting poll. The first scope is described as "View your meetings" and the second as "View all user meetings".